**`onUserAudioStatusChanged` and mute state**

`onUserAudioStatusChanged` is the audio-status callback of `BotDelegate` in the Zoom plugin's Linux Video SDK example. For every user in the list it receives, it calls `user->getAudioStatus()`, which returns an `IZoomVideoSDKAudioStatus*`. After confirming that this pointer is not null, it calls `isMuted()` and logs the user's name with `Muted=Yes` or `Muted=No`.

```cpp
IZoomVideoSDKUser* user = userList->GetItem(i);
if (user) {
    IZoomVideoSDKAudioStatus* audioStatus = user->getAudioStatus();
    if (audioStatus) {
        printf("[EVENT] Audio status for %s: Muted=%s\n",
              user->getUserName(),
              audioStatus->isMuted() ? "Yes" : "No");
    }
}
```